**`SELF_HOSTED_RUNNER_SKIP_AGENT_PROXY_CHECK`**

`SELF_HOSTED_RUNNER_SKIP_AGENT_PROXY_CHECK=1` makes the Claude Code self-hosted runner start sessions without checking that it can reach the self-hosted Agent Proxy. The runner also registers directly, so it needs direct access to the Anthropic API. Set it only when your `--exec-path` program gives sessions a route to the proxy, or trust in its listener certificate, that the runner lacks. Sessions still need the proxy, as do HTTPS clones without `--use-anthropic-git-proxy`. The variable is unset by default; self-hosted environments are in public beta on Team and Enterprise plans.